**One AWS role, one bundle: the limit on Claude Tag role connections**

An IAM role in AWS can be connected to Claude Tag in exactly one access bundle. Once an organization Owner, or an admin with full Claude Tag management permission, has connected it, that role's single connection is taken. Trying to connect the same role again under **Cloud roles**, on the **Federated agent access** page in admin settings, produces the error "This role is already connected in the bundle".